Cloud environments (`type: cloud`) in the Claude Managed Agents beta do not provide zero data retention, or ZDR. Managed Agents does have a ZDR exception, but its scope is narrow: it covers self-hosted Managed Agents under Legacy ZDR and nothing else. Self-hosting means running the sandboxes on the developer's own infrastructure, which is the alternative to a cloud environment. A cloud sandbox therefore falls outside the exception and keeps the status "Not eligible".